**One token for several MCP tunnels? (Claude Enterprise)**

*We run a staging tunnel and a production tunnel. Can I generate one long-lived token myself and paste it into both deployments?*

No on both counts. In Claude Enterprise, every MCP tunnel token is tied to a single tunnel, so staging and production each need their own. Creating them is also an Owner's job: someone with the Owner or Primary Owner role makes them in claude.ai and picks the lifetime of each one. That applies to both kinds of token. A connect token lets a tunnel client connect and receive the tunnel's requests. A setup token lets the setup component manage the tunnel's certificate authorities. If you don't hold one of those roles, ask an Owner and name the tunnel that the token is for.